**Migration memo: from self-hosted sandboxes to our own Managed Agents server**

**Where we are.** Claude Managed Agents offers three hosting options. Cloud sandboxes, the default, leave everything with Anthropic. We use the second option, self-hosted sandboxes, where we run the workspaces for agent tools and Anthropic runs the service and the model. This memo covers the third, self-hosted Managed Agents, in which we run the service too and the model is at Anthropic or a provider we choose.

**Why move.** Our model calls now have to go to Amazon Bedrock. Provider choice is one reason to self-host the service, and it also covers Claude Models on Google Cloud (Google managed), Microsoft Foundry, and a company's own model gateway. The other reason is having to store agents, sessions, and session history yourself. If running tools locally were still our only need, we would stay put.

**What carries over.** Our server will have the same API as the hosted service, so the SDK and the `ant` CLI work with it. Some features are exclusive to the hosted service, so we must check ours first.

**What is new.**
- Staff create agents and run sessions in the console, a webpage at our server's address, signing in through our identity provider.
- Environments and their environment keys come from the admin CLI, `cma-server-admin`. Its platforms are Linux (x86-64 and Arm) and macOS on Apple silicon.

**What changes in security.** The self-hosted sandboxes security model continues to apply, with two differences. We take over Anthropic's share, including server security, memory store hosting, and detection of unusual usage. We also need one deployment per trust level, not just a separate workspace and environment for each boundary.